Two concurrent tasks have to shut down together in a TypeScript Claude Managed Agents client: `runTools()`, which iterates the `runner` from `client.beta.sessions.events.toolRunner`, and the developer's own event loop, `followSession`. The loop's exit aborts the runner, and a `finally` block aborts the signal that the loop's requests use. Since an early return would stop tool execution mid-turn, the loop reconnects until the turn ends. `Promise.all` inside `try` ties the two together.

```typescript
const stop = new AbortController(); // followSession passes the signal to its requests
try {
  await Promise.all([runTools(), followSession(stop.signal).finally(() => runner.abort())]);
} finally {
  stop.abort();
}
```